Agent definitions can live in a repository like any other code in the Claude Managed Agents beta, and so can environments and skills. Files such as those in `agents/<agent-name>/` are synced by `ant apply`, which works with `claude-lock.json`. Once an agent is managed this way, change it by editing its file, because an update made elsewhere causes the next `ant apply` to refuse to run. For calling the API from a shell, with `@file` inlining and `--transform`, the same `ant` CLI is the tool.